**Q: I assumed Claude Code plugins can only be installed from some kind of store. My colleague just sent me one as a folder. Is that usable?**

Yes, Claude Code can load a plugin from a folder that someone gives you. There are three ways to get a plugin. The most common is a marketplace, which is a catalog that lists plugins and says where to fetch each one; it isn't a hosted store. The second is a folder like your colleague's. The third is building your own. All three give you the same kind of thing: a directory of skills, agents, hooks, MCP servers, or other components, loaded as one unit. Review the folder first, because whatever a plugin runs, it runs as you.